**Q: When I type "Hello Claude" and hit send, the model gets character codes, right? Like "H" is 72 and "i" is 105?**

Not quite. What arrives is a list of numbers, but it isn't one number per character from a fixed table, and it isn't the raw string either. For the text "Hi!", those two representations would look like this:

```
string:   "Hi!"
numbers:  [ 72, 105, 33 ]
```

A language model such as Claude uses a different scheme. The text is split into chunks, and each chunk gets one number from a vocabulary the model learned. A chunk of text together with its numerical ID is called a token. Your "Hello Claude" therefore reaches the model as a list of token IDs, one for each chunk.